**Settings > Billing in Claude: which subscriptions it covers**

Settings > Billing is where a Claude Pro, Max, or Ultra subscription bought on the web is managed, including its payment method and invoices. It does not cover subscriptions started inside Claude for iOS or Claude for Android. Those are charged by the Apple App Store or Google Play, and the subscriber manages the payment method and finds receipts in the app store account.